Olu keeps his projects lean. His interactive unit converter for a chat assistant is one small HTML page, and he would like to ship it without adding a package. He has been using a helper class from a library, and he wonders whether the converter can work without it.

The converter is an MCP App, an interface that a Model Context Protocol (MCP) server returns for display in the conversation. The helper is the `App` class from `@modelcontextprotocol/ext-apps`, and it is a convenience wrapper, not a requirement. A developer who prefers to avoid dependencies or needs tighter control can implement the MCP Apps postMessage protocol directly.

For Olu, that means exchanging JSON-RPC messages such as `ui/initialize` and `tools/call` with the host over postMessage himself. The protocol's specification lives in the `modelcontextprotocol/ext-apps` GitHub repository. If he prefers convenience, keeping the `App` class remains a valid choice.